A grading model that may only answer `correct` or `incorrect` is forced to guess every time it's uncertain. Evals of Claude models use such a model, called an LLM judge, for free-text answers that code can't check. The fix taught in Claude Academy is to add a third allowed value to the judge's verdict, its decision on a single answer, so that it can report being unable to tell. This value, the most important of the three, is `unknown`.